**Q: grtwo-docs plugin for Claude: how does it authenticate, and what plan do I need?**

The plugin connects with OAuth, an authorization standard, using your grtwo-docs account. You therefore need an account with grtwo-docs to make the connection. Its listing in the Claude marketplace on claude.com also states that a Pro or Pro Plus subscription is required. With the subscription in place and the account connected, you can use grtwo-docs from a Claude conversation to publish Markdown or HTML as public or restricted links, and to list, retrieve, update or delete your documents.